Oleg wants text from Claude to appear gradually in his Ruby terminal app, and on version 1.1.0 of the library he has been stitching raw events together himself. He also has a test that asserts on the wording of an error about streaming.

Three releases of the Anthropic Ruby SDK (anthropic-sdk-ruby) affect him. Version 1.2.0 (2025-07-18) added streaming helpers, the alternative to his manual event handling. Version 1.3.0 (2025-07-28) added a beta stream implementation and a fine-grained tool streaming example. Version 1.4.0 (2025-08-05) updated the streaming error message to say 'required' instead of 'recommended'.

That last change touches his test: an assertion that looks for 'recommended' has to look for 'required' once he is on 1.4.0 or later.